**My runner machine is already signed in to our git host. Will private clones keep working behind the Agent Proxy, or should I clone in a checkout hook?**

With Claude Code's self-hosted Agent Proxy (public beta), on a runner without Anthropic-managed git, neither approach works as you'd hope.

Unless a `checkout` hook prepares the repository, the runner's HTTPS clones travel through the proxy, and the machine's own git sign-in isn't used. A git host that requires a sign-in needs a credential in a Claude Tag bundle.

A clone run by the `checkout` hook itself on such a runner bypasses the proxy, so the runner egress rule blocks it.

When you allow a git host with a new domain entry, remember it starts **Read-only**, and `git clone` needs `POST`.